Before an AnnData object can be used with an scvi-tools model, three things have to be in place: raw counts rather than normalized values, a selection of highly variable genes, and a correct call to `setup_anndata()`. This list of key requirements opens the data preparation reference that ships with the scvi-tools skill in Anthropic's Bio-Research plugin, which is published in the anthropics/knowledge-work-plugins repository on GitHub.